After a run of her recipe-planning agent, Ingrid prints the array of messages she handed to the loop and finds only her original question in it. Claude's replies and the pantry lookups are missing, and she suspects a bug.

This is how the Anthropic Ruby SDK's beta tool runner works. The runner, which executes Claude's tool calls and continues the conversation, copies the `messages` array it is created with, and also one assigned with `runner.params = …`, so the caller's own array stays as it was. The conversation so far, tool calls and results included, is in `runner.params[:messages]`:

```ruby
my_messages = [{role: "user", content: "What can I cook tonight?"}]
runner = client.beta.messages.tool_runner(
  model: "claude-sonnet-5-6",
  max_tokens: 1024,
  messages: my_messages,
  tools: [CheckPantry.new]
)
runner.each_message { puts _1.content }

runner.params[:messages] # the conversation so far
my_messages              # unchanged
```

`CheckPantry` is Ingrid's `Anthropic::BaseTool` subclass.